A marketing agency's reporting agent talks to two outside services. One takes a bearer token in `Authorization`, and the other expects its key in a header called `X-Api-Key`. The developer listed only the second header in the settings, and the first service stopped receiving its credential.

On a self-hosted Claude Managed Agents server, `egress.swap_header_names` (`CMA_EGRESS__SWAP_HEADER_NAMES`) names the request headers in which the egress gateway, the proxy that sandboxes use to reach public hosts, can put a credential's value. The default is `Authorization`. A list of your own replaces that default instead of extending it, so include `Authorization` along with the new header:

```yaml
egress:
  gateway_enabled: true
  swap_header_names:
    - Authorization
    - X-Api-Key
```

This excerpt leaves out the gateway's required key file, CA certificate, and proxy address settings. Set the header list only with `egress.gateway_enabled: true`; otherwise the server doesn't start.